A tool use request on the Claude API is priced by adding up the input tokens sent to the model, counting those in the `tools` parameter, and the output tokens the model generates. Server-side tools can bring a third component, a usage-based charge; web search, for example, charges per search performed. Client-side tools have no such component, so a request using them is priced the same as any other Claude API request.